**Q: Our design work is only acceptable with the right logos, fonts and templates. Can Claude keep materials like that together for a type of task?**

A skill does this. Skills in Claude package what a task needs, and they help when quality depends on specific examples, templates, domain knowledge or assets. Bundling them keeps quality consistent. For example:

- A **brand compliance skill** bundles logo files, color codes, approved fonts and layout templates.
- A **technical documentation skill** references notation guides and terminology standards and uses diagram templates.
- A **legal contract skill** checks against standard terms and applies clause libraries and approval checklists.

The first one matches your case. Skills require the Code execution and file creation setting to be on.